**We lowercased the user profile ID for a Google Cloud customer's EFS key. Same thing for our Azure customer, right?**

No, Azure goes the other way. For a customer-held Azure Key Vault key under Enterprise Frontier Safeguards (EFS) on Claude Platform, the customer adds a tag named `anthropic-efs-user-profile` and sets it to the user profile ID with its capitals kept. An ID such as `uprof_011CZkZCu8hGbp5mYRQgUmz9` goes in exactly as written. Lowercasing applies to the Google Cloud KMS label.

The customer adds this tag where Anthropic's Azure Key Vault guide adds the organization tag, so the key setup includes both. Afterward, they send you three values: the vault URI, the key name, and the tenant ID.